Organization settings in Claude Enterprise is where connector setup happens. The connectors an administrator adds (links that give Claude access to other applications) and each group's connector scoping live there, alongside the groups and their role assignments. By default each member connects their own account, a step called the member gate. Where the organization uses enterprise-managed authorization (EMA), which provisions access centrally through the identity provider, the administrator sets up that gate there too. EMA is available only for connectors whose provider has built support for it.